A backend developer named Olu has a home-made HTTP wrapper for the Claude API. He is extending it to switch on his organization's pending storage bucket and needs to know which version and beta headers to send. The method is Activate External Storage (`POST /v1/organizations/external_storage/{external_storage_id}/activate`), a beta call that verifies a pending bucket in the organization's own cloud account and makes it available.

It accepts `anthropic-version`, an optional string, and `anthropic-beta`, an array of `AnthropicBeta` values. Anthropic's example requests, both for `api.anthropic.com` and for Claude Platform on AWS, carry these values:

```
anthropic-version: 2026-10-21
anthropic-beta: efs-2026-10-01
```

Olu can add both lines to his wrapper for this call, alongside whichever authentication his platform uses.